Data that has already been encrypted under an organization's CMEK setup in the Claude API depends on the same config when it is decrypted. Because of that dependency, the provider settings are effectively frozen as soon as any workspace references the config. The config in question is the external key, returned as a `BetaExternalKey` object, and the frozen settings are its provider fields, which the beta Update External Key endpoint accepts as `provider_config`.